**I'm new to webhooks. Can my server just trust whatever Zoom posts to my endpoint and start handling it?**

No. The authentication guide in the REST API skill of the partner-built Zoom plugin, which lives in Anthropic's knowledge-work-plugins GitHub repository, says that for webhook security you should verify the request signature. A webhook is an HTTP request that Zoom sends to your server with an event in its body. In the guide's Node.js example, the route handler calls a verification function as its very first step, and it reads the event from `req.body` only after that check has passed. A request whose signature does not match is turned away, so its body never reaches your event-processing code.